**`client.beta.organization.workspaces.update` with the `efs-2026-10-01` beta**

`workspaces.update`, under `client.beta.organization` in the Python SDK, takes a workspace ID, an `inference_data_privacy` value and a `betas` list to detach a customer-owned Amazon S3 bucket used with Enterprise Frontier Safeguards (EFS, beta). The `human_review` entry switches Anthropic Human Review on again. It is there because a detach that leaves review off might be refused.

```python
client = anthropic.Anthropic()

workspace = client.beta.organization.workspaces.update(
    "wrkspc_01JwQvzr7rXLA5AGx3HKfFUJ",
    inference_data_privacy={
        "safeguards_storage": {"type": "internal"},
        "human_review": {"type": "enabled"},
    },
    betas=["efs-2026-10-01"],
)
```